**`fileUpload` in the Linear GraphQL API**

`fileUpload(contentType, filename, size)` obtains a pre-signed upload URL for a binary attachment in Linear. Its response contains `uploadFile`, which holds `uploadUrl`, `assetUrl` and `headers`. According to the linear-api skill reference in Anthropic's claude-tag-plugins repository, the caller then sends the file's bytes with a PUT request to `uploadUrl` and afterwards references the file by `assetUrl`.

```graphql
fileUpload(contentType, filename, size)
# returns
{ uploadFile { uploadUrl assetUrl headers } }
```